**From external records to chats and projects**

When your own records determine whose chats and projects must be retrieved, those people first have to be matched to Claude user IDs. Fetch the users of each relevant organization from the Claude Compliance API, keep the ones that your external records select, and pass their IDs on to chat and project queries. This sequence is the typical eDiscovery flow, and it begins at List organization users.